**Q: I destroyed an `anthropic_workspace_service_account` and the service account is still in the workspace. Bug?**

If that workspace is your organization's default workspace, this is the expected behavior of the Anthropic Terraform provider. There, `terraform destroy` on `anthropic_workspace_service_account` only puts the account's role back to `workspace_user`, and the account remains. In any other workspace, the destroy removes the service account from that workspace.

The matching resource for people is `anthropic_workspace_member`, and destroying it removes the user from the workspace. Permanently archiving a service account, along with its service account keys, is what destroying the separate `anthropic_service_account` resource does.